With Daffy MCP, a Claude marketplace plugin for members of the donor-advised fund Daffy, a user can see their giving history in Claude. The listing names three ways to do so. Donations can be pulled up by year or by charity, contributions can be reviewed, and a fund statement can be exported as CSV for tax time.